An engineer for a chess-coaching app has delayed moving one piece into Terraform: the setting that forwards telemetry to her observability platform. She fears that importing it will wipe the API key it sends along with each request.

It won't. In the Anthropic Terraform provider, an imported `anthropic_beta_telemetry_destination` keeps the request headers it sends, including that platform's API key.

What she will notice is that the generated configuration has no `headers_wo` argument. The API never returns header values, so they can't be written into the file. The headers remain on the destination regardless.

If she wants Terraform to manage them, two arguments have to be set together: `headers_wo` with the header values, and a new `headers_wo_version`. Both go into the same apply.